The Sendcloud plugin for Claude, which connects a merchant's Sendcloud shipping account to Claude, lists six contract tools. Five of them create, list, fetch, update and delete contracts, in the order shown below, and the last one gets the contract schemas.

```
contracts_scp_post_create_contract
contracts_scp_get_all_contracts
contracts_scp_get_specific_contract
contracts_scp_patch_contract
contracts_scp_delete_contract
contracts_scp_get_all_contracts_schemas
```